# Code review: a pull request that commits Claude Code's local settings file

The pull request adds two files. The first is `.claude/settings.json`:

```json
{
  "model": "claude-sonnet-5",
  "permissions": {
    "allow": ["Bash(npm run test *)"]
  }
}
```

The second is `.claude/settings.local.json`, which the author created by hand:

```json
{
  "model": "claude-opus-5-5"
}
```

**Comment on `.claude/settings.json`: approved.** Committing this file is how a team shares permissions, hooks, and plugin settings with everyone who clones the repository. Mention in the description that some of it waits until each teammate trusts the folder, and that a few keys have no effect from a repository file.

**Comment on `.claude/settings.local.json`: remove it from the commit.** This file is for changing a setting for yourself in one project. Claude Code applies it over the committed file, so your `claude-opus-5-5` value beats the team's `claude-sonnet-5` in your sessions with no commit needed. Tracking it also has a cost: `allow` rules in the local file bypass the workspace trust step only while the file is untracked.

**Why git picked it up.** Claude Code adds `**/.claude/settings.local.json` to your global git excludes file the first time it writes the file in a repository that doesn't already ignore it. You wrote this one by hand and Claude Code hadn't written to it yet, so adding it to `.gitignore` was up to you.

**Where to look for that entry.** The global excludes file is `core.excludesFile` if your global git config sets it to an absolute or `~`-prefixed path. Failing that, it is `$XDG_CONFIG_HOME/git/ignore`, or `~/.config/git/ignore` when `XDG_CONFIG_HOME` is unset.